**Identifying a response from `POST /v1/messages`**

To tell one Claude Messages API response apart from another, a developer needs a unique identifier, and every reply to a create-message request (`POST /v1/messages`) includes one as a string. How long that string is and what it looks like are not fixed, since both can change over time. The reply also labels its own kind with a constant, which never varies from `"message"`. The identifier is found in `id` and the constant in `type`, both top-level fields of the returned `Message` object.